**Making `Esc` dismiss a selection in Claude Code**

Pressing `Esc` in the normal prompt view of Claude Code's fullscreen rendering (research preview) ordinarily leaves selected text highlighted. If you want `Esc`, or any other key that normally preserves the highlight, to drop the selection, bind that key to the `selection:clear` action. The action ships without a default binding, so it takes effect only after you assign a key.